BWG Global Research, a plugin in the Claude Marketplace, includes four tools for search and retrieval. Two are search tools, `bwg_search_documents` and `bwg_search_shared_custom_library`, and two are fetch tools, `fetch` and `fetch_shared_custom_library`. They are four of the plugin's nine tools; the remaining five concern events and schedules. BWG's listing says that users can search its research Library based on subscription entitlements.